Links can enter a conversation through the output of tools that your application runs, and Claude's web fetch tool can normally retrieve them. If a URL found nowhere except in such client-side tool results should be off limits, those results can be removed as a valid origin. The control for this in the Claude API is the `url_sources` parameter, added to the `web_fetch` tool entry as follows:

```json
"url_sources": {"client_tool_results": {"type": "none"}}
```